**We already parse `result.error` when a run ends. Do we need a second parser for the `workflow_run.error` event, and what does that event cover?**

One parser is enough. In Claude Managed Agents (beta), the `error` object on `workflow_run.error` has `type` and `message`, the same fields as `result.error` on `workflow_run.status_ended`.

The event covers two situations for dynamic workflows. It reports the error of a run that exists, and it also reports a start that the server refused. Its `workflow_run_id` is `null` when no run was created, so handle that case when you log. In Python, with the error held as a dictionary:

```python
def describe(workflow_run_id, error):
    who = workflow_run_id or "no run created"
    return f"{who}: {error['type']}: {error['message']}"
```